A consultant sets up Claude Desktop for several clients. One client uses a fixed key, another runs a script that supplies credentials, and a third has its people sign in themselves. She wants each client's configuration to state plainly which method it uses.

The managed key `inferenceCredentialKind` does that. Claude Desktop v1.8555.0, released on 2026-05-21, added it as an enum for the credential kind and listed four values: `static`, `helper-script`, `interactive` and `vendor-profile`. In MDM, meaning plist or registry deployment, she uses the full key name. In a local file or bootstrap remote configuration, the JSON path is `inference.credential.kind`. For the client with the script she writes:

```json
{
  "inference": {
    "credential": {
      "kind": "helper-script"
    }
  }
}
```

Each client's devices need v1.8555.0 or later, the first release to include the key.